An automated bookkeeping agent reconciles accounts over dozens of tool calls. Its developer wrote code that tallies tokens after each step and pastes "you have this much left" into the conversation. The team is now upgrading from Claude Opus 4.8 to Claude Opus 5.6 and would like to drop that code.

A task budget covers this need. It tells Claude Opus 5.6 how many tokens it has for a full agentic loop, meaning the whole multi-step run. The feature is in beta, and a Messages API request that uses it must send this beta header:

```text
task-budgets-2026-03-13
```

Trying task budgets is a recommended change for anyone moving to Claude Opus 5.6 from Claude Opus 4.8, 4.7, 4.6, 4.5, or 4.1.